**`/pdf-viewer:fill-form`**

`/pdf-viewer:fill-form` is the form-filling command of the PDF Viewer plugin, which Anthropic publishes in its anthropics/knowledge-work-plugins GitHub repository. The command fills PDF form fields interactively. Completion is guided and proceeds field by field, and a live preview shows the form as it is filled, which gives the user visual feedback along the way.

```
/pdf-viewer:fill-form
```